**Q: Does Tel Aviv or the UAE region have some kind of Middle East routing profile for Claude on Bedrock?**

Neither has one. Claude in Amazon Bedrock (`bedrock-mantle`) has inference profiles, which route across regions within a geography, for US, EU, JP and AU only. For the Messages API, Tel Aviv (`il-central-1`) and UAE (`me-central-1`) list the Global endpoint type and nothing more. Cape Town (`af-south-1`) and São Paulo (`sa-east-1`) are in the same position.

None of these four regions is marked "In-region only" either, so direct single-region routing without an inference profile isn't listed for them. Global means that requests are routed dynamically across all available regions for maximum availability, with no pricing premium.